# How to write a first Claude Approvals policy

Claude Approvals (public beta on Team and Enterprise plans, part of Claude Ship) checks GitHub pull requests against a list of rules kept in `.claude/approvals.yml`. These steps produce a one-rule policy that asks for two people on every change.

**1. Create the file.**

```yaml
# .claude/approvals.yml
version: 1
mode: observe
rules:
  - purpose: "A change takes two people, and Claude doesn't approve."
    paths: ["**"]
    verdict: { claude: comments, seats: 2 }
    advisory: [claude/code_review]
```

**2. Check each setting against your intent.**

| Setting | Effect |
|---|---|
| `mode: observe` | Starts the policy in observe mode, where the check shows what the policy would decide |
| `purpose` | States why the rule exists |
| `paths: ["**"]` | Matches every file |
| `seats: 2` | Asks for two people, one of whom can be the author |
| `claude: comments` | Claude doesn't approve |
| `advisory: [claude/code_review]` | Keeps automatic Code Reviews |

**3. Merge it into the default branch.** After the prerequisites are met, anyone able to merge a policy file there can turn Approvals on. The exception is an organization where an Owner or Claude Ship admin has turned Approvals off. In that case it stays off even when a policy file merges.

**4. Look at a pull request.** Approvals adds a check named **Claude Approvals** to the pull requests that it evaluates. The title states what's still needed, for example **Waiting on human review from any person (1/2)**. With this policy, expect titles that begin with **(observe mode)**, which signals that the policy wasn't enforced when the check ran.